**Multi-block messages in the Claude API**

A multi-block message is an assistant message whose `content` list holds several blocks. The Claude API returns one when Claude decides to use a tool, meaning a function that the developer described in the request's `tools` parameter. The blocks carry both text and tool usage information. This structure differs from a simple text-only response, which consists of a single text block. In Python, the blocks are found in `response.content`, where `response` is the value returned by `client.messages.create()`.